A production editor opens a chart folder and sees the numbering jump from 18 straight to 28. She wonders whether nine images were lost. The gap is expected under the chart index of Task 4 in the initiating-coverage skill, which belongs to the equity-research plugin in Anthropic's financial-services repository. The 25 required charts are numbered 01–18 and 28–34. Numbers 19–27 and 35 belong to the 10 optional charts. A folder holding only the required set therefore runs from `chart_18_competitive_benchmarking.png` directly to `chart_28_dcf_sensitivity_heatmap.png` and ends at chart 34. Adding between one and ten optional charts fills some or all of those slots and takes the total into the 26–35 range.